**The "Export" menu in Claude Docs**

"Export" takes a doc out of Claude Docs in a format you choose. Click it and pick one of these:

- Word (.docx)
- PDF (.pdf)
- Markdown (.md)
- Google Docs
- HTML, listed under "More formats"
- Plain text, listed under "More formats"

For a presentation, you can instead ask Claude to turn the doc into one with Claude Slides.